Buttons seem to be missing when the new Owner of a translation bureau's claude.ai organization reviews how Claude reaches the glossary server. Clearing the browser cache changes nothing.

With MCP tunnels in Claude Enterprise, what's absent tells the Owner the situation:

* **One tunnel's page has no Connect tokens section.** The tunnel comes from the research preview, so follow the procedure for upgrading from research preview. A **Beta** badge or **Beta token** on the page also marks a research preview tunnel.
* **The Tunnels page allows only archiving and revoking.** This is expected when the organization has lost the use of tunnels.

The first state concerns a single tunnel, and the second concerns the whole organization. In the second state, keep in mind that archiving a tunnel is permanent.